Passing a limited, well-defined task to a separate AI agent is the job of one plugin in the Claude marketplace. The receiving agent is a CLI (command-line interface) or TUI (terminal user interface) tool, and the ones named in the listing are Claude Code, Codex, Cursor, Hermes and Pi. The plugin that covers this handoff is called Delegating to Agents.